# Design Note: Inside and Outside the Claude Desktop Sandbox

Claude Desktop on Claude for Government runs part of its Chat and Cowork activity in a sandbox, which is a dedicated virtual machine on the user's own device. Not everything that Claude produces passes through it. This note sorts three kinds of output by the side of the boundary on which they fall.

**Shell commands are inside.** In Chat and Cowork, a shell command executes in the virtual machine. Its write access to the device is limited to attached folders and the task's working folder. A command may write to another path in the virtual machine, `/tmp` for instance, but no folder on the device will contain that file.

**Artifacts are outside.** Claude writes an artifact, which is an interactive page, and the Claude Desktop application displays it on the user's device without the sandbox. Both Chat and Cowork offer artifacts. One consequence follows for configuration: an agency that has **Advanced file analysis in Chat** switched off should expect artifacts to stay available, since their display happens outside the sandbox.

**Designs and decks are outside.** Users make these with Design and Slides. They open on the device, outside the virtual machine, and Claude Desktop keeps them in its application data directory (`%LOCALAPPDATA%\Claude-3p` on Windows, `~/Library/Application Support/Claude-3p` on macOS, `~/.config/Claude-3p` on Linux).

This note is limited to Chat and Cowork. Code sessions in Claude Desktop follow a different model and run on the workstation itself.